**Registration handles in the MCP TypeScript SDK v2**

A registration handle is the value returned by `registerTool`, `registerResource`, or `registerPrompt` in v2 of the MCP (Model Context Protocol) TypeScript SDK, `@modelcontextprotocol/server`. Changing a handle sends the matching `list_changed` notification. On a tool handle, each of `disable()`, `enable()`, `update()`, and `remove()` sends `notifications/tools/list_changed`.

```typescript
const exportTool = server.registerTool(
  "example_export_data",
  { description: "Export workspace data (export-enabled plans only)" },
  async () => ({ content: [{ type: "text", text: "Export started" }] })
);
exportTool.disable(); // Sends notifications/tools/list_changed
```

Behind `createMcpHandler`, each request has its own server instance, so changes there are published through the handler instead.